Reusing the commerce-agents shopping skills on the Claude Agent SDK means loading them through the CLI's `Skill` tool instead of `load_skill`. Two pieces make that work in `shopping_agent_sdk`. Prompt-side, the static prompt from `shopping_agent.prompt` holds the skill index along with an addition from `commerce_common/agent_sdk.py`, `SKILL_TOOL_ADAPTER`, that steers the model to `Skill`. File-side, the contents of `../skills/*` are linked into a gitignored `.claude/skills/` folder, and the options permit `Skill` for those names; the linking is done by `ensure_project_skills`.